The Quick Reference table in Anthropic's pdf skill (`skills/pdf/SKILL.md` in anthropics/skills) names the best tool for each PDF task. It assigns pypdf to merging, using `writer.add_page(page)`, and to splitting, with one page per file. Text and table extraction go to pdfplumber, through `page.extract_text()` and `page.extract_tables()`. Creating PDFs is given to reportlab, using Canvas or Platypus. For OCR (optical character recognition) of scanned PDFs, the table lists pytesseract and says to convert to image first.